**Forecasting the cost of a long session**

An estimate for a fifty-turn session that counts only user messages and visible replies leaves out an item on Claude Sonnet 5.6: the reasoning from previous turns, which remains in context and is charged as input. Teams coming from Claude Haiku 4.5, Claude Sonnet 4 or Claude Sonnet 4.5 should expect that lengthy conversations may become more expensive for this reason. The same upgrade gives them more space to work with, through a bigger context window and output limit.